Students in an online pottery course post photos for critique from Opus 5.5, and the app cannot carry more than 12. It drops the oldest photo whenever a new one arrives, which rewrites history at every upload.

Opus 5.5 has preserved thinking on the Claude API: changing an earlier message invalidates the `thinking` blocks after it. Downscaling at ingestion is preferable. When a cap on user-turn images is unavoidable, the stripped set should be a deterministic function of the append-only history and should fall to the cap minus a headroom.

```python
def oldest_to_strip(total, cap=12, headroom=4):
    dropped = 0
    for n in range(1, total + 1):
        if n - dropped > cap:
            dropped = n - (cap - headroom)
    return dropped
```

Here the cap is crossed once every five photos. Headroom only makes breaks rarer, and each crossing remains an edit that costs the reasoning after it.